**Core wrapper (Zoom Video SDK for React Native)**

"Core wrapper" is the first heading in the React Native module map of the partner-built Zoom plugin for Claude, found in Anthropic's knowledge-work-plugins repository. According to the map, the core wrapper of the Zoom Video SDK for React Native has two entries. One is `native/ZoomVideoSdk`. The other is a set of four provider/hooks modules, made up of one provider and three modules under `hooks/`:

```
ZoomVideoSdkProvider
hooks/useZoom
hooks/useSdkHandler
hooks/useSdkEventListener
```

Helpers and types are listed under separate headings of the same map.